Pre-release Claude API capabilities are switched on one at a time, each by its own beta header. In TypeScript, the header string is placed in an array called `betas` inside the message request. These capabilities ship early so that developers can test them and give feedback ahead of general release. The Anthropic SDK exposes most of them, though not necessarily all, under the client's `beta` property. Here the header is the one for context editing:

```typescript
const client = new Anthropic();
await client.beta.messages.create({
  betas: ["context-management-2025-06-27"],
  model: "claude-opus-5-6",
  max_tokens: 1024,
  messages: [{ role: "user", content: "Explain recursion briefly." }]
});
```